Getting a 401 or 403 from the Zoom Phone API even though OAuth is working suggests one of two problems: the scopes do not match, or the authorization has gone stale. The diagnosis comes from the decision tree that closes the Zoom Phone 5-Minute Preflight Runbook, a checklist in the Zoom plugin of Anthropic's knowledge-work-plugins repository. An earlier step of that runbook has developers confirm that the app was installed or re-authorized after scope changes.